**Got a Claude gift code, no button to click. Where does it go?**

Go to claude.ai/gift/redeem in a web browser and enter the gift code there. That page redeems a Claude gift subscription directly, so it works as an alternative to opening the gift email or link and clicking "Redeem your gift." Make sure you're signed in to Claude on the web, since gifts can't be redeemed in the Claude mobile app. Any Claude account can redeem the gift, no matter which email address received it. Keep the deadline in mind as well: a Claude gift subscription expires 365 days after the purchase date.